A `null` in place of structured data is expected after streaming in the Anthropic PHP SDK for the Claude API. When the message was put together from stream events by `MessageAccumulator`, calling `parsedOutput()` on it gives `null`. The data can still be read from the text block. Decode `$block->text` as JSON and hand the result to the static `fromArray` method of the `StructuredOutputModel` subclass that describes the output. With a subclass named `Person`, the call is `Person::fromArray(json_decode($block->text, true))`.